**Design note: sharing Claude Code extensions across three teams**

*Problem.* The web, mobile and data teams each want the same release workflow in Claude Code, plus some guidance that applies only to parts of one repository.

*The workflow becomes a skill.* A skill is a `SKILL.md` file that holds instructions, knowledge or a workflow. Claude loads it automatically when it is relevant, and a developer can also call it directly by typing `/skill-name`. The format follows the Agent Skills open standard, to which Claude Code adds invocation control and subagent execution.

*The skill ships inside a plugin.* A plugin packages skills, hooks, subagents and MCP servers as one installable unit, so the release skill can travel with a hook or an MCP server that belongs with it. Skills from a plugin carry a namespace in the form `plugin-name:skill-name`. A skill named `release` in a plugin named `platform-tools` is `platform-tools:release`, and it coexists with a `release` skill from another plugin.

*Teams get the plugin from a marketplace.* A plugin marketplace is a catalog of plugins that records where to fetch each one, and it is how plugins are distributed across teams. Each developer adds the marketplace one time and afterward installs plugins from it by name.

*Repository-specific guidance goes into rules.* Rules are modular instruction files in `.claude/rules/` that load alongside CLAUDE.md, the project's instruction file. Guidance about database migrations gets YAML `paths:` frontmatter, which makes that rule load on demand, only for matching files. Sessions that never touch those files keep a leaner context.